# Decision guide: Zoom UI Toolkit or raw Video SDK

The partner-built Zoom plugin in the anthropics/knowledge-work-plugins repository ends its UI Toolkit preflight runbook with an SDK selection guardrail. The guardrail separates two options by how much of the interface a team wants to build and control.

| What the project needs | What the runbook says to use |
|---|---|
| A low-code, prebuilt Video SDK UI | UI Toolkit |
| Full custom rendering and control | Raw Video SDK |

Choosing the UI Toolkit still leaves work for the developer, and the same runbook names it.

Authentication remains. The UI Toolkit still needs a Video SDK JWT (JSON Web Token), and the runbook allows that token to be generated server-side only. The SDK secret must never be exposed client-side, so picking the low-code option does not remove the server's part in issuing tokens.

Package compatibility needs a check. The runbook advises validating the peer dependencies of the installed package and notes that a mismatch in React version is common.

Styling and lifecycle need attention too. The toolkit's CSS has to be loaded, and `closeSession`/`destroy` should be called on teardown so that stale UI state is avoided.

A team that wants a ready-made Video SDK interface picks the UI Toolkit and takes on these checks. A team that has to render and control everything itself is directed by the guardrail to the raw Video SDK.